**I run Claude Code for my company, and hardly anyone knows our internal plugins exist. Can Claude Code nudge people toward them when they're relevant?**

Yes, through the setting `pluginSuggestionMarketplaces`. It names the plugin marketplaces whose plugins Claude Code may offer as contextual install suggestions. Those suggestions show up in two places: in spinner tips, and pinned at the top of the **Discover** tab in `/plugin`.

Each suggestion comes from the plugin's `relevance` declaration in its marketplace entry, so that is where your plugin authors supply it. The key is managed-only, meaning it goes in the settings your organization deploys. A listed marketplace must also be registered on the machine and, unless it's the official marketplace, have its source declared in the same managed settings.